A game studio's technical director sketches the path every code change takes on a whiteboard: someone reads it, someone repairs what broke, someone signs off. He wonders whether one Anthropic product handles each of those stages on GitHub.

Claude Ship, launched in beta on November 23, 2026, has three parts that together carry a pull request through review, fix and approve until it is ready to merge. Code Review was already generally available at that launch. The other two were new agents in public beta. PR Steward works on failing checks, merge conflicts and review feedback. Claude Approvals applies an approval policy that the team writes as a file in the repository. On the whiteboard, the director can mark one of the three parts as generally available and the other two as public beta as of that date.